**Add the CA or replace the CA: two different repairs**

Adding the CA and replacing the CA are the two remedies for a certificate authority (CA) that isn't active on a Claude Enterprise MCP tunnel using your own certificates. Adding is for a CA that was never added to the tunnel. Replacing is for a CA that was revoked or has expired. An Owner's lookup of the `ca.crt` fingerprint under **Certificates** on the tunnel's page is where you learn that the CA isn't active.